A background session that you open from Claude Code's agent view appears in the fullscreen renderer every time, including when you selected the classic renderer with `/tui default`. This is expected behavior. Such sessions use the alt-screen renderer no matter what value is stored in `tui`, the settings key that otherwise chooses Claude Code's terminal UI renderer.